**I'm new to Claude Tag. In what situations would I actually store a credential in a Bundle through the API?**

A Claude Tag Bundle credential is a stored secret that lets Claude call an outside service from Slack. Managing these credentials with the Claude Tag API (beta, Claude Enterprise organizations only) fits four situations:

- The service that Claude should call accepts an API key, a password, or a private key.
- A pipeline or a secrets manager rotates your secrets.
- You have to audit which credentials a given Bundle holds.
- Claude must stop using a particular credential.

As an example, a team whose secrets manager replaces its billing API key matches the first two cases at once.